Sam, a nursing student on the free Claude plan, ran out of messages during a Sunday study session. On Tuesday he seemed to get a different number of messages before being stopped, and he has started keeping a tally to work out the exact allowance.

A tally will not produce one fixed number. The free Claude plan has a session-based usage limit, and it resets every five hours. How many messages a user can send varies based on demand, which can account for Sam's two different experiences. Anthropic may also impose other types of usage limits so that all users get fair access. Claude notifies Sam when he has reached his limit. He can then wait for the five-hour reset, or consider a paid subscription for additional usage. The Help Center article "How do usage and length limits work?" has more detail.